**`evaluated_permission` across all three tool-call events**

`evaluated_permission` is carried by every tool-call event in Claude Managed Agents. On `agent.tool_use`, emitted for built-in tools, and on `agent.mcp_tool_use`, emitted for MCP tools, its value is `allow`, `ask` or `deny`, and an `evaluation` field usually accompanies it. "Usually" matters, so code should tolerate a missing `evaluation`. On `agent.custom_tool_use` the field guides the client's own action: read it to see whether to run the call and send `user.custom_tool_result`.